**The browser toolset in the Anthropic Python SDK: what it is and who supplies what**

A *toolset* is one entry in a request's `tools[]` array that declares a whole family of tools, called members. `browser_toolset_20260801`, exposed through the beta interfaces of the Anthropic Python SDK, is such an entry. When the model acts on a browser, the call arrives as a `tool_use` block in which `name` holds the member and `toolset_name` holds `"browser"`.

The members are `navigate`, `list_tabs`, `new_tab`, `switch_tab`, `close_tab`, `read_page`, `get_page_text`, `read_console`, `read_network`, `find`, `form_input`, `file_upload`, `scroll_to`, `screenshot`, `zoom`, `left_click`, `right_click`, `middle_click`, `double_click`, `triple_click`, `hover`, `left_click_drag`, `left_mouse_down`, `left_mouse_up`, `mouse_move`, `scroll`, `type`, `key`, `hold_key`, `wait` and `javascript_exec`.

None of these members touches a browser until you supply a *driver*, the class that turns each call into a real browser action. The SDK includes no driver and no URL policy. It provides the abstract class `BetaAbstractBrowserToolset20260801`, which your driver subclasses, and the anthropics/claude-quickstarts repository has an example driver for the Chrome DevTools Protocol.

A driver passes its options up with `super().__init__(**options)` and overrides only the members its backend supports. Any member left alone is sent to the API as `enabled: false`. Each override receives a context and an `input`, the parsed `BetaBrowser<Member>Input`, and that type's docstring is the member's contract:

```py
def navigate(self, context: BetaToolsetCallContext, input: BetaBrowserNavigateInput) -> BetaBrowserNavigateResult:
    ...
```

Between the model and the driver sit three checks that you write and the SDK runs. Your `url_policy` examines `navigate` calls, your `file_policy` examines `file_upload` calls, and after those your `confirm` is asked about every call.